An escape room designer tests puzzles by having Claude Sonnet 5.6 attempt them, hoping to see where a solver might go astray. The Go tool prints each solution, but the "solver's notes" column is blank, and the developer suspects a parsing bug.

The parser is fine. In the Anthropic Go SDK, reasoning arrives in a `ThinkingBlock`, and its `Thinking` string is empty by default on Fable 5/5.1/5.2, Mythos 5/5.1/5.2, Opus 4.7+ and Sonnet 5+. On those models display defaults to omitted, and the text has to be requested. The opt-in is the `Display` field of `ThinkingConfigAdaptiveParam`, the config for adaptive thinking:

```go
adaptive := anthropic.ThinkingConfigAdaptiveParam{
    Display: anthropic.ThinkingConfigAdaptiveDisplaySummarized,
}
params.Thinking = anthropic.ThinkingConfigParamUnion{OfAdaptive: &adaptive}
```

With `ThinkingConfigAdaptiveDisplaySummarized` set, the tool has thinking text to place in the notes column.